**`forceLoginMethod` and `forceLoginGatewayUrl` on CI runners**

These managed settings direct Claude Code to sign in through a Claude apps gateway:

```json
{
  "forceLoginMethod": "gateway",
  "forceLoginGatewayUrl": "https://claude-gateway.internal.example.com"
}
```

They belong on developer machines and should be left off CI runners. On a machine whose managed settings set them, a session that authenticates with `ANTHROPIC_API_KEY`, `ANTHROPIC_AUTH_TOKEN` or `apiKeyHelper` exits at startup. Gateway sign-in also uses a browser device flow that a developer must approve, so CI jobs should be configured against the model provider directly.